**I don't know yet whether our forward proxy intercepts TLS. How much does the answer change the work for a Claude Enterprise MCP tunnel?**

Quite a lot, so find out early. With a proxy that doesn't intercept TLS, you only set the forward proxy's address, configure the proxy, and continue the deployment.

If it does intercept TLS and you build images for interception, gather these as well:

- Docker
- cosign 3 or later
- a container registry
- your choice of certificate option
- your network team's copy of the forward proxy's root certificate authority (CA) certificate

You also have to choose what an intercepting proxy inspects: everything, or everything except the tunnel client.